"Check for exposed secrets in the files I changed" is the kind of plain request a Claude Code user can make instead of typing a slash command, as is "scan my code for security vulnerabilities." Natural-language requests like these are an alternative to `/aikido:scan` when the Aikido Security plugin is installed.